A piano-practice app's agent is getting a place to keep notes on each student, and the developer's instinct is to paste in the opt-in string already seen elsewhere in the project, just to be safe.

With Claude Managed Agents (beta), the feature is Memory Stores, and the extra string would break it. Memory Stores has a beta header of its own, `agent-memory-2026-07-22`, which the Anthropic SDK sets by itself on every `client.beta.memory_stores.*` call. If the developer also adds `managed-agents-2026-04-01`, the general Managed Agents header, the request carries both headers, and a memory store request with both returns a 400.

The correct code therefore adds no beta value to these calls. One nearby case differs: attaching a memory store to a session is a session call, and it still uses `managed-agents-2026-04-01`.